**If Claude heads in the wrong direction in the Claude Desktop Code tab, do I have to hit stop before I can correct it?**

You don't. Claude reads project files, makes changes, and runs commands according to your permission mode (its autonomy setting), and you can redirect it at any point in two ways.

The stop button interrupts immediately. The alternative is to type a correction and press **Enter**, which sends it while the running action continues. Claude reads your message as soon as that action completes and adjusts before its next step. So use stop when the current action itself must end now, and type a correction when it can finish first.